**Q: My service account works in our default workspace, but I need it in a second one too. It belongs to the organization, so shouldn't it reach every workspace automatically?**

It doesn't. An Anthropic service account (`svac_...`, a non-human identity) lives at the organization level, but the one membership that every service account has is in the organization's default workspace. For it to act in any other workspace, add it as a member of that workspace. The requirement covers federated tokens minted through Workload Identity Federation, and it also covers service account keys scoped to the organization. An organization-scoped key therefore doesn't get around the membership step.